**Allow "Always allow" for connector tools** works alongside custom role grants on Claude Enterprise plans. This organization setting controls whether members can skip per-task approval for write-capable connector tools in Claude Cowork. When the setting and a role grant differ, the most restrictive layer wins, and a role grant can't override the organization setting.